"Back to Individual Contributor (IC)", a guest lecture by Grab's Ryan Law listed on claude.com, is meant to help attendees decide whether a move between individual contributor (IC) and manager fits where they are now. The listing applies this to either direction, from IC to manager or from manager to IC, with lessons from someone who has switched more than once. Attendees are also meant to leave with a picture of what being a senior IC looks like in the AI era.